A part-time development assistant at a hospice foundation has a limited login to the organization's fundraising system. He would like to ask Claude about this week's gifts, and he wonders about two things: whether the figures will be current, and whether Claude will show him more than his login normally does.

For the Givebutter app for Claude, both points are settled by how it works. Claude retrieves answers directly from live Givebutter data, so the response comes from the account itself and no exported file is involved. Claude also respects existing account permissions: it can only access what the connected account can see. If the assistant connects his own Givebutter account, the answers are bounded by that account's view, and records outside it stay out of Claude's reach.